**Q: My refresh token is long, and I'm worried that a Managed Agents vault won't accept it. How long can it be? Separately, I'd rather the secret didn't land in Terraform state.**

The release notes for Anthropic Java SDK 2.61.0 (2026-09-04) covered both points. That release raised the Managed Agents vault refresh token limit to 8192 characters, so compare your token's length against 8192. If you remember a lower limit, it predates this change.

Version 2.61.0 also listed a client change that kept vault credential secrets out of Terraform state by means of write-only arguments. Both items arrived together, so 2.61.0 is the Java SDK version to check your dependency against.